# Design note: nullable fields and unions for web and advisor results

Our service models tool results from the beta Claude Messages API (`POST /v1/messages`) in hand-written TypeScript types. This note records where those types must allow null or more than one shape.

**Web search.** A `web_search_tool_result` block has a `tool_use_id` string and an optional `caller`. Its `content` is a union of an array of `web_search_result` blocks and a lone `web_search_tool_result_error` object, so we narrow with `Array.isArray`. In each result, `url`, `title` and `encrypted_content` are strings, and only `page_age` may be null.

**Web fetch.** A `web_fetch_result` has a string `url`, a `content` block of type `document`, and `retrieved_at`, the ISO 8601 retrieval time, which may be null. A fetched document's `title` is nullable, unlike a search result's. The `citations` configuration is nullable as well, and its `enabled` flag defaults to `false`. The `source` is base64 PDF or plain text.

**Advisor.** Both `advisor_result` and `advisor_redacted_result` have a nullable `stop_reason` for the advisor sub-inference, the advisor model's own generation. Its values match those of the top-level message `stop_reason`. We flag an `advisor_result` as truncated on `max_tokens`, which means the output hit the tool's `max_tokens` value or the advisor model's policy cap.

```typescript
type SearchHit = {
  type: "web_search_result";
  url: string;
  title: string;
  encrypted_content: string;
  page_age: string | null;
};

type FetchedPage = {
  type: "web_fetch_result";
  url: string;
  retrieved_at: string | null;
  content: {
    type: "document";
    title: string | null;
    citations: { enabled: boolean } | null;
    source:
      | { type: "base64"; media_type: "application/pdf"; data: string }
      | { type: "text"; media_type: "text/plain"; data: string };
  };
};
```